Claude Console lists only the Claude Console organizations that are linked beneath a Claude Enterprise parent organization, never the parent itself. The parent's absence during Admin API key creation is therefore expected behavior. A parent organization centralizes identity across all linked organizations and carries no workloads. For full Compliance API access, the primary owner or an organization owner creates a Compliance Access Key in claude.ai.